`check`, `tunnel-client` and `mcp-proxy` are the containers whose logs explain a failing new pod of a Claude Enterprise MCP tunnel on Helm. For `Init:Error` or `Init:CrashLoopBackOff`:

```bash
kubectl -n mcp-tunnel logs <pod> -c check
```

For `CrashLoopBackOff`:

```bash
kubectl -n mcp-tunnel logs <pod> -c tunnel-client --previous
kubectl -n mcp-tunnel logs <pod> -c mcp-proxy --previous
```

Correct the value that the error names, and apply the change. A certificate error from `check` is the exception: review the causes of `tls handshake failed`. Swap in your install name if it differs.